**Input entered in the instant a session moves away**

Aisha, a site reliability engineer, types fast. She pressed `←` in Claude Code to send her conversation to the background and entered a `!` shell command at almost the same moment. Now she wonders whether it ran somewhere out of sight.

The answer depends on the version. Pressing `←` moves the conversation into a background session and opens agent view, a research preview feature. Claude Code v2.1.296 made a prompt or `!` command entered during that move get stopped or left unsent, with its text kept in prompt history. On that version or later, Aisha can recall the text from history and send it again.

Before v2.1.296, the response or command kept running unseen, and a prompt sent right after `←` could run a second time unseen. A prompt typed while `SessionStart` hooks were still running was lost: it wasn't sent and wasn't in prompt history.